A DevOps contractor scripts a routine that reads Claude's GitHub access for a client's Slack setup, edits it and writes it back. He knows the read omits some access and fears the write will silently delete what he never saw.

In the Claude Tag beta organization API, that mostly cannot happen. A Bundle is a set of grants attached to Slack channels or workspaces. Reading its repositories omits access to a personal account's repositories and access that Claude's GitHub App cannot use now. Update Bundle Repositories leaves any access that a read does not return as it is:

```
POST /v1/organizations/claude_tag/bundles/{bundle_id}/repositories
```

There is one exception. Adding an `owner/*` entry removes access to a repository that Claude's GitHub App no longer reaches in that GitHub organization. His script should treat adding `owner/*` as the one step that can remove access the read did not show.